Pointing an existing login profile of the Anthropic CLI (`ant`) at a different API host is a config edit, as is changing its workspace or organization. Those settings live in keys named `base_url`, `workspace_id` and `organization_id`, among others, and `ant profile set` is the command that changes them:

```sh
ant profile set base_url https://api.anthropic.com --profile <name>
```

The named profile has to be there already, because editing cannot bring a new one into existence. For a new profile, sign in with `ant auth login --profile <name>`. An edit also leaves previously issued credentials bound as they were.